Mixing, routing, tempo, export: the assistant inside a music-production app now has so many tools that its developer wants Claude to look up the relevant ones itself. Tool search on the Claude API is meant for that, and the C# SDK provides it on the non-beta `client.Messages.*` endpoint through the class `ToolSearchToolRegex20251119`.

There is one trap. A developer used to tools such as `MemoryTool20250818`, which is written as `new ToolUnion(new MemoryTool20250818())`, may expect an empty constructor to be enough here as well. For tool search, the `Type` property must be set explicitly when the object is built inside `new ToolUnion(...)`:

```csharp
new ToolUnion(new ToolSearchToolRegex20251119
{
    Type = ToolSearchToolRegex20251119Type.ToolSearchToolRegex20251119
})
```

The value repeats the class name twice, first with the suffix `Type` and then unchanged after the dot. The finished `ToolUnion` goes into the request's `Tools` list.